Every month, the maker of a crossword-hint service pastes request counts into a spreadsheet to work out how much each of its two AWS regions consumed. The service calls Claude through Claude Platform on AWS, the Claude API run by Anthropic and billed through AWS Marketplace.

The spreadsheet duplicates something the platform already does. Requests target a workspace, and six things roll up by workspace: usage, quotas, cost, files, batches, and Skills. Each workspace is also bound to exactly one AWS region. Put together, a per-workspace figure always belongs to one region, which gives per-region breakdowns in the Claude Console at `platform.claude.com`.

To read them, the maker opens the **Usage** page for tokens by workspace and the **Cost** page for costs by workspace. The workspace created in `us-west-2`, for instance, accounts for the traffic sent through the `us-west-2` endpoint.